**Our shared HTTP wrapper kills anything that runs past a fixed total duration. Does that clash with long resumable responses?**

It clashes if that duration is shorter than the server timeout. With Resumable Messages, in beta on the Claude API, a response that stops at the server timeout can pause and return a resumption token. A client that abandons the request earlier is no longer waiting when that response arrives.

When your client limits the time of a whole request, make the limit equal to or higher than the server timeout. The rule holds whether you resume by hand or let the SDK do it. If the wrapper's cap can't be raised and a request can't run for 60 minutes, shorten the server timeout instead, so that the turn pauses sooner.